The ppt-template-creator skill in Anthropic's anthropics/financial-services repository requires the PowerPoint skills it generates to document placeholders by `idx`, the index that python-pptx exposes as `placeholder_format.idx`. The stated reason is that placeholder idx values are template-specific. Its SKILL.md template provides a Placeholder Mapping table for each layout, with the columns idx, Type, Position and Use, to be filled in from analyzing the user's template.